**Q: VS Code user here. Our gateway signs in through our identity provider. Do I use `/login` like the terminal people?**

Not in your case. In an organization managed from the Enterprise Admin Console, Claude Code can need a second sign-in, to the gateway or cloud provider, after `claude auth login`. Terminal users do it with `/login`. When that second sign-in goes through your organization's identity provider, Google, or Microsoft Entra ID, developers who use VS Code open a terminal and run this instead:

```text
claude auth login --organization-gateway
```

There is one more step if your organization uses an Amazon Bedrock proxy: after signing in, start the conversation in VS Code again.